A user who remains locked out of Claude after SCIM emails from PingOne or PingFederate were corrected may be blocked by a rogue free org or a ghost account, meaning a seat held under the wrong email; check for both, then clear browser cookies and try again. More broadly, an SSO/SCIM email mismatch fix for an Enterprise or Console organization is verified when sampled provisioning-log emails match the SSO format, an affected person signs in via SSO after clearing claude.ai cookies, and free accounts have stopped appearing.